**Creating `origin/HEAD` without naming a branch**

To give Claude Code's `/security-review` its missing `origin/HEAD` ref without typing the default branch's name, let the remote supply it: run `git fetch origin`, followed by `git remote set-head origin --auto`.

Two errors are possible. `error: Not a valid ref` means the clone doesn't fetch the branch, so widen the refspec and retry:

```bash
git remote set-branches --add origin <branch>
git fetch origin
```

`error: Cannot determine remote HEAD` means no default branch is advertised, so replace `--auto` with the branch name, as in `git remote set-head origin <default-branch>`.